`onUserNetworkStatusChanged`, the real-time quality callback of `IMeetingServiceEvent` in the Zoom Meeting SDK for Windows, takes four parameters. `type` is a `MeetingComponentType` that identifies audio, video or share. `level` is the `ConnectionQuality` value. `userId` is an `unsigned int` that tells which user the update concerns. `uplink` is a `bool` that is true for sending and false for receiving. The Zoom plugin's service quality example declares them in this order:

```cpp
void onUserNetworkStatusChanged(
    MeetingComponentType type,
    ConnectionQuality level,
    unsigned int userId,
    bool uplink
) override
```